**Our Workspace has a few hundred people, but my Claude API call to list its members returned only 20. Is 20 a hard cap?**

No, 20 is only the default page size. The List Workspace Members endpoint (`GET /v1/organizations/workspaces/{workspace_id}/members`, among the Claude API's beta organization endpoints) accepts an optional `limit` query parameter, a number that sets how many items come back per page. Leave it out and you get `20`; set it to any value from `1` up to `1000`. For a few hundred members, a larger page can hold the whole list:

```bash
curl "https://api.anthropic.com/v1/organizations/workspaces/$WORKSPACE_ID/members?limit=1000" \
    -H 'anthropic-version: 2026-10-21' \
    -H "Authorization: Bearer $ANTHROPIC_API_KEY"
```

The real ceiling per page is `1000`, so a Workspace larger than that needs more than one request.